A team that reaches Claude through Claude Platform on AWS and wants to check how much Claude Code is being used takes a different route from a team on the Claude API. The Claude API team can call the Claude Code Analytics API, an Admin API endpoint for daily usage and productivity metrics. The AWS team instead looks in the Claude Console, on the page named **Usage**.